A session that runs normally is no proof that every plugin loaded. When the Claude Agent SDK receives a plugin path that doesn't exist, it skips that plugin and keeps the session going. The way to verify is to read the init message and look for each plugin in its `plugins` list, which omits any skipped one. In Python:

```python
import asyncio
from claude_agent_sdk import query, ClaudeAgentOptions, SystemMessage


async def main():
    options = ClaudeAgentOptions(plugins=[{"type": "local", "path": "./my-plugin"}])
    async for message in query(prompt="Hello", options=options):
        if isinstance(message, SystemMessage) and message.subtype == "init":
            print(message.data.get("plugins"))


asyncio.run(main())
```